A travel-booking assistant on Claude Fable 5.2 starts returning a 400 after its developer adds an instruction in the middle of a conversation. He appends it directly after the assistant's ordinary text reply. Because the team recently dealt with preserved thinking, the check that ties each `thinking` block to the conversation that produced it, he assumes a thinking block has gone stale.

The cause is placement. In the Claude API, a mid-conversation `role: "system"` message must follow a user message, or an assistant message that ends in a server-tool result. Anywhere else it is a 400, and that 400 is not a binding failure. Moving the message after the traveler's next turn fixes it:

```json
[
  {"role": "assistant", "content": "Here are three flights."},
  {"role": "user", "content": "Book the second one."},
  {"role": "system", "content": "Confirm the fare before booking."}
]
```

A user message carrying `tool_result` blocks is also a valid predecessor.